**A colleague told me Revealed is only for sales reps. I work in marketing, so I assume it isn't aimed at me?**

That assumption is mistaken. Revealed's Claude marketplace listing names three groups of users: Sales, Marketing, and RevOps teams. According to the listing, these teams use Revealed, an account intelligence layer for commercial teams selling into healthcare and life sciences, for four jobs. They run daily triage, prepare for meetings, prioritize accounts, and ground outreach "in a real, recent signal." The listing attributes all four uses to the three teams together, without assigning any one job to a single team, so marketing staff are among the stated users.